A way to share what happens in a Claude Code session arrived in beta on June 18, 2026. On that date Anthropic said that Claude Code could now capture its work as a live, interactive web page, which opens in any browser. Anthropic's name for such a page is an artifact, and the changelog listed the feature as Artifacts, under the Engineering department, for Team and Enterprise accounts.